**Claude Platform on AWS · refresh credentials** is an option in Claude Code's `/login` flow for refreshing AWS credentials without a restart. It depends on `awsAuthRefresh`, the setting that stores an AWS login command, being configured:

```json
{
  "awsAuthRefresh": "aws sso login --profile my-profile"
}
```

Run `/login`, select **3rd-party platform**, and then pick the option under **Using 3rd-party platforms**. Claude Code runs the configured command and re-reads the AWS credentials.